# How to ship a remote MCP server inside a plugin for Claude Desktop on 3P

A plugin for Claude Desktop on 3P can bring remote MCP (Model Context Protocol) servers with it. You declare them in the plugin's `.mcp.json` file, and Claude Desktop lists each one as a connector. When the plugin comes from one of your organization's marketplaces, or a user added it, Claude can use those servers in any task, chat, or Code session that loads the plugin.

**1. Write the entry.** Add the server to `.mcp.json` in Claude Code's format. An `oauth` field isn't needed, even for a server that requires sign-in. Do not write `"oauth": true`, because Claude Code skips a server whose entry says that.

**2. Validate from the terminal.** Point the command at the plugin's own folder:

```bash
claude plugin validate <plugin-folder>
```

**3. Try the server in the app.** A pass in the terminal is not enough. Claude Desktop runs its own version of Claude Code, and that version can skip an entry that your terminal's version accepts. Seeing the connector listed proves nothing, since a skipped server still appears as a connector while Claude is unable to use it.

**4. Tell users about sign-in.** For a server that requires OAuth, every user signs in two times: once for **Code** and once for the rest of Claude Desktop. The path is the same in both places. The user opens **Plugins**, selects the plugin, and looks for the server's row under **Connectors**.